Each need of a Claude Code plugin points to a particular component. Connecting to a database or an API calls for MCP, the Model Context Protocol. Automation driven by events, such as validation or notifications, calls for hooks. An autonomous task (validation, generation, analysis) suits an agent, and user configuration belongs in settings, stored in `.local.md` files. Specialized knowledge and actions the user initiates, like deploy, configure or analyze, both go into skills. This five-way mapping comes from the `/plugin-dev:create-plugin` command of the plugin-dev toolkit.